# Decision guide: which state does a machine get on the floor schematic?

In the Claude for Manufacturing plugin, the `daily-production-report` skill draws a floor schematic and gives each machine a state based mainly on OEE (overall equipment effectiveness). These questions settle the state of a machine whose match to an asset is confirmed.

**Is the machine down right now?** Then it is poor, whatever the day's OEE was. An ongoing outage has a null duration, so the box shows the start time, as in "down since 02:20", and never "down 0 min".

**Does it lack an output or downtime row?** Then it reads "no data" in neutral grey. The rule is called "absent is not zero": the machine is left out of every average, named in the list under the schematic, and never shown as 0% OEE.

**Does it have a row but no computable OEE?** This happens when output has no scrap or no ideal cycle time recorded. The box is neutral grey with "OEE N/A", availability is still shown, and the reason is listed below the drawing.

**Does it have an OEE?** The thresholds apply. Until the plant sets its own values, the skill uses these configurable defaults:

| State | Default |
|---|---|
| Good | OEE at or above 75% |
| Watch | OEE from 60% up to the good line |
| Poor | OEE below 60% |

Thresholds colour OEE only. They never recolour a down machine, a no-data machine or an unconfirmed mapping.

**Is a safety record involved?** A safety-flagged diagnosis record gives the machine an outline in the critical colour and the words "see safety block". That block stays first under the title, above the schematic. If a record is blocked because `safety_flagged` is missing, it does not colour the machine, which carries "blocked, safety status unknown".